Forty people visited Marisol's stand at a dental equipment trade show, and three weeks later most have stopped answering. She runs marketing for the manufacturer and needs something written that her team can act on.

Kowalah, a plugin in the Claude marketplace aimed at marketing team leaders, works from a description of the job at hand. According to its listing, the user tells it the project they are on, and it drafts the plan, brief or reply. The listing gives three examples of such projects: a campaign, an event, or leads going cold. Marisol's case matches the third. She would tell Kowalah that her trade show leads are going cold, and by the listing's account it would produce a draft, which could be a plan for the team, a brief or a reply.